**Q: I set `submitLabel: 'save'` on a text field in my Claude Code mod, but the word "save" isn't on screen. Is the prop broken?**

Probably not: the field most likely doesn't have the focus yet. An `Input` in a Claude Code mod looks different depending on focus. Without it, the field shows its label and its placeholder, for example `Title` followed by `Type a title and press Enter` in gray. Once the field has the focus, three things change: the label turns bold, a cursor appears, and your `submitLabel` text shows after the `⏎` sign. When the user starts typing, the typed text replaces the placeholder, and `⏎` with `save` follows it. Press Tab to move between the pane's controls until the field is focused, and the word should appear.